**Template: writing up latency findings for a Claude API application**

Use this outline to report where a Claude API application's time goes and what to try. A lever here means any change that might shorten the wait.

**1. Traffic covered.** List each kind of traffic the code has. If there is more than one, for instance a chat endpoint and a nightly summarization job, repeat parts 2 to 4 for each. They are profiled, ranked and reported apart because one combined number is misleading. An application with only one kind of traffic omits this part entirely.

**2. Biggest contributor.** State which term of the latency equation (the breakdown of a task's wait into its parts) is largest, and attach the evidence. Example wording: "Chat endpoint: the long prompt is read again on every call; the request-building code shows no caching."

**3. Shortlist of levers.** Pick levers that match the place where this workload waits. Most levers will not earn a place on any one workload, so a few entries with reasons serve better than a full catalog. The owner's own interest is also reason enough to add or drop one.

| Lever | Reason it fits | Size | Cost note |
|---|---|---|---|
| Prompt caching, static content first | Long prompt reread on each call | Largest | |
| Pre-warming | First request after a quiet spell is slow | Small | Costs more |

**4. Rules for the last two columns.** Write seconds in the size column only when the change was timed; otherwise use largest, medium or small, so that an estimate cannot pass as a measurement. A lever that costs money and fits the workload keeps its row and is flagged as costing more. Hiding it would be as wrong as pushing it.